The OpenTelemetry documentation for Claude Platform is split across five pages. An overview compares SDK and API tracing coverage. The SDK tracing page handles installation and tracer provider setup, while the API tracing page explains adding a destination. A telemetry destinations API reference specifies the requests and fields for destinations. The fifth page, the span reference, lists span names, parents, children and attributes.